A knife sharpener turned kitchenware seller has written long, careful listings covering steel type, handle material, care instructions and dimensions. Pasted into a social post, they run on for paragraphs, and he asks how much of that text belongs in a caption.

Very little, according to the social-content-engine skill in Anthropic's small-business plugin. When turning a Shopify product into a post, Claude is told to "write the benefit line from the description, not with it." The benefit line is the line in the post that says what is good about the product. The skill's reasoning is that product descriptions are written for a product page, not a feed. Its method is to pull the one concrete thing from the description and drop the rest. For one of his knives, that means a single specific point taken from the listing, with the remaining details left out of the post.